**We're on Claude Platform on AWS. Do I hit api.anthropic.com with a Bearer key to get a workspace, like the direct API?**

On Claude Platform on AWS, both the host and the authentication differ. Get Workspace, a beta organization workspaces endpoint, is called at `aws-external-anthropic.$AWS_REGION.api.aws`, and the request is signed with AWS SigV4 using your AWS credentials:

```bash
curl https://aws-external-anthropic.$AWS_REGION.api.aws/v1/organizations/workspaces/$WORKSPACE_ID \
    -H 'anthropic-version: 2026-10-21' \
    --aws-sigv4 "aws:amz:$AWS_REGION:aws-external-anthropic" \
    --user "$AWS_ACCESS_KEY_ID:$AWS_SECRET_ACCESS_KEY" \
    -H "x-amz-security-token: $AWS_SESSION_TOKEN" \
    -H "anthropic-workspace-id: $ANTHROPIC_AWS_WORKSPACE_ID"
```

The region appears in both the hostname and the `--aws-sigv4` string. The access key ID and secret go in `--user`, and the session token goes in `x-amz-security-token`. Two workspace variables are involved: `$WORKSPACE_ID` in the path names the Workspace to retrieve, while `$ANTHROPIC_AWS_WORKSPACE_ID` fills the `anthropic-workspace-id` header.